A laundromat chain's scheduling assistant has its Claude client configured with five retries. One new task involves a Claude API path that has no typed method, and the developer worries that reaching it means losing those settings. It does not. The Anthropic Python SDK exposes HTTP verbs on the client for undocumented endpoints, including `client.get` and `client.post`, and these requests respect client options such as retries.

```python
import httpx2
from anthropic import Anthropic

client = Anthropic(max_retries=5)

response = client.post(
    "/foo",
    cast_to=httpx2.Response,
    body={"my_param": True},
)

print(response.json())
```

In this example, `/foo` stands in for the real path and `my_param` for a real field. The path is the first argument, the payload goes in `body`, and `cast_to=httpx2.Response` names the response type from `httpx2`, the HTTP library that the SDK uses. The `max_retries=5` setting covers this call as well.